# Temporary measures in a self-hosted Claude Managed Agents upgrade, and when each one ends

Some preparations for 0.20.0 are meant to last only for a while. Each has a condition that tells you when it's no longer needed, so record that condition next to the change.

| Measure | Applies from | Keep it until |
| --- | --- | --- |
| `dispatcher.retentionDays` held at `0` for a paused agent on Kubernetes | 0.17.0 or earlier | That agent's sessions have run again |
| Client support for two names of one custom tool | 0.17.0 or earlier | Existing sessions end |
| A raised `limits.event_stream_idle_timeout` | 0.16.0 or earlier | Clients reconnect and list past events |
| `mcp.max_result_bytes` set to `102400` | 0.16.0 or earlier | You're sure of keeping 0.20.0, and servers have memory for results of up to 8 MiB |

The two tool names arise because releases after 0.17.0 disallowed the `ant__` prefix. You rename the tool in a new agent version and point coordinators and clients to that version, and clients accept the old name alongside the new one in the meantime.

The timeout is a stopgap for a change after 0.16.0, when the server began closing streams that go 10 minutes without an event.

The MCP value keeps stored results within the old 100 KiB limit. A larger stored result can end its session permanently if you roll back.

One related change from 0.16.0 or earlier is driven by size rather than by a waiting period. If a session has hundreds of megabytes of events, at about 140 MB for 10,000 turns, raise `limits.max_event_read_bytes` beyond that size and add server memory. Otherwise the session can end permanently.